**A 400 error at the top effort levels**

When a Claude API request fails with a 400 at one of the highest effort levels, a possible cause is the pairing of two settings. Acceptance of an effort level depends on both the model and the request's `thinking` configuration, and certain configurations refuse the top levels. To keep such errors out of an effort sweep (a run of the same samples at several effort levels), restrict `output_config.effort` to values valid for that model together with that `thinking` setting.